Choosing how a research project should be evaluated starts with three questions: the primary goal (A/B/C/D, covering understanding biology, enabling new capabilities, solving a practical problem, or something else), what success would look like in 3-5 years, and who cares if it succeeds. From there, Claude and the user are meant to jointly pick the optimization function and position the work for maximum impact. This is the Phase 1 opening prescribed by Optimization Function Selection, a skill in the bio-research plugin of Anthropic's knowledge-work-plugins repository.